**Q: If our rotation handoff runs on a schedule with no one watching, I can get the picture from that one message, can't I?**

A: Yes, that is the design. The claude-tag-oncall plugin for @Claude Tag in Slack states that unattended output stands on its own. Routine handoff runs always open with a fixed run-summary block, which lists the window, the counts, the open items and a needs-a-human part. They also attach at least one chart. The stated purpose is that someone reading only that message has the whole picture. The skill that produces the handoff at rotation change, scheduled or on request, is `oncall-handoff`.